**Startup order for a traced Java service that calls Claude**

Picture a Java service that sends one warm-up request to the Claude API at startup and then handles user traffic. If the warm-up request belongs in the OpenTelemetry traces, tracing setup must come earlier in the startup sequence than that request. The rule for the Anthropic Java SDK is that the earliest call you want traced is preceded by the registration of an OpenTelemetry tracer provider, such as an `SdkTracerProvider` passed to `OpenTelemetrySdk.builder().setTracerProvider(...)` and registered with `buildAndRegisterGlobal()`.